Who builds and runs the approval gates in an AI-native software development lifecycle? A platform engineer together with a release or change manager. The review policy is written by a tech lead. Specs and the intent, the statement of what to build, belong to a product owner. Security has its own lead from the start, while engineering, security and assurance have an executive sponsor. Most organizations need these roles, says the "Assign your owners" guidance in Anthropic's December 17, 2026 article "The path to an AI-native SDLC."